**New to this, sorry if it's obvious! When I save transcripts for the claude-api skill's eval report, do I attach what the tool returned to the tool call entry, or log it as a user message?**

Neither. A tool's output gets its own turn in the trace file, placed after the `tool_call` turn that produced it, with the role `tool_result`:

```json
{"role": "tool_result", "content": "{\"price\": 187.42}"}
```

Notice that `content` is a string. The tool returned a price as JSON, and that JSON is serialized into text, which is why the inner quotes are escaped. Write one `tool_result` turn for each tool result in `traces/<id>_rep<k>.json`, then continue the list with whatever came next, such as the `assistant` turn with the final answer.